**When hipaa-default is present in a Claude Code session**

The `hipaa-default` mod, a hooks-based Claude Code plugin that holds mods and settings hooks to an administrator's blocks and denies, is seated once the session knows that its organization is under HIPAA. Being seated means taking its place first in the `prepend` tier of hooks. That knowledge can arrive at two times. A session that knows from the start has the mod from the start, and a session that learns later gets it from the moment it learns.